**`.mcp.json` in Anthropic's Legal Productivity Plugin**

`.mcp.json` is the file in which tool connections for Anthropic's Legal Productivity Plugin are configured. Those connections use MCP (Model Context Protocol) servers to link the plugin to tools such as chat, cloud storage, an office suite and a project tracker. According to the plugin's README, it degrades gracefully when tools are unavailable: it will note the gaps and suggest manual checks.